Anthropic's case study on Juno, an AI health assistant for chronic illness that runs on Claude, describes the path to diagnosis as longest for rare conditions. It cites studies that found an average of 7.6 years in the U.S. to reach a correct diagnosis, through visits to as many as eight physicians and two to three misdiagnoses along the way. Juno wants to compress that timeline.